**End-customer ZDR eligibility check: when it is due**

The eligibility check on Claude Platform is due before you offer one of your customers (an "end customer") zero data retention (ZDR) on a model the check covers. Anthropic can give you a later date for a specific model. If it has, you complete the steps for that model by that date instead. The Platform Zero Data Retention terms are a possible exception, since you might need to accept them before the later date.